After a planning meeting, the lead engineer at a greenhouse-automation company has a task: run the crop-advice agent's server on the company's own Kubernetes cluster, with growers uploading leaf photos to it. She is looking for the switch that lets her start.

What she describes is self-hosted Claude Managed Agents, where the company operates the server itself. Access is by request, and the request goes to the company's Anthropic account team, so contacting them is her first step.

It is worth asking colleagues first. If she belongs to a Claude Console organization that already has access, she signs in to the Claude Console at https://platform.claude.com and switches to that organization.

The leaf photos are a later job. They call for the Files API, which is in preview on self-hosted servers and stays off until she provides a file store.